**Q: My Zoom integration broke and I can't tell which part is at fault. Does the Zoom Plugin have anything for that?**

It does. The skill to use is `skills/debug-zoom/SKILL.md`, one of the primary entry skills of the Zoom Plugin in partner-built/zoom-plugin of the anthropics/knowledge-work-plugins repository. Its stated purpose is to "isolate the failing integration layer", which fits a case where something has stopped working and the cause has not been located yet. Debugging broken Zoom integrations is one of the plugin's primary capabilities, and the README lists this skill as the `/debug-zoom` slash workflow. Like the plugin's other workflows, it is defined in a `SKILL.md` file under `skills/`.